**Q: I connected the wrong bucket while preparing Enterprise Frontier Safeguards on Claude Platform on AWS. If I remove that storage destination, does the bucket disappear too?**

No, the S3 bucket stays. A storage destination and the bucket it points to are separate things, and deleting the destination doesn't delete the bucket.

The permission for deleting a destination is the `aws-external-anthropic` action `DeregisterAccountExternalStorage`. If you use a policy of your own, allow it on `Resource: "*"`. One limit applies in Enterprise Frontier Safeguards (beta): once a workspace uses the bucket, that bucket is tied to your organization and its storage destination can no longer be deleted. Treat that tie as permanent.